**`url_sources.user_input` (Managed Agents `web_fetch`)**

`user_input` is the member of `url_sources` that controls whether URLs in the text of user messages may be fetched by a Managed Agents agent's `web_fetch` tool. The value is a `BetaManagedAgentsWebFetchURLSourceUserInput` or null. A null means the field was not set, and in that state URLs from user messages are allowed. It appears in the `web_fetch` config of the agent object returned by the Claude API's Create Agent endpoint (`POST /v1/agents`), a beta endpoint that needs `managed-agents-2026-04-01` in `anthropic-beta`.